To see a shopping agent and a merchant agent share a single wireless carrier catalog, look at the telecom demo in anthropics/commerce-agents. On its customer-facing side, plans are laid out in a comparison matrix, questions about upgrades are answered from the account that is signed in, service facts for a plan appear ahead of adding it to the cart, and checkout is staged. The carrier is a demo one whose data comes from fixtures. Anthropic's repository calls it ACME Mobile and stores it in `examples/telecom`.